**Q: I came across trade-study-report in Anthropic's plugin repo. What does it produce?**

trade-study-report is a skill in the Claude for Manufacturing plugin, which lives in the anthropics/claude-plugins-official repository on GitHub. You give it a filled-in trade study matrix, meaning the criteria, weights, design options and scores your team is using to choose a design, along with the analysis results behind those scores. From these it produces two things: a scored comparison of the options and a decision memo. Every score is cited to its source, so a reviewer can trace each number back to where it came from. The plugin's README describes Claude for Manufacturing as a reference implementation that is not actively maintained or monitored and is provided AS IS, without warranty.